**Four Tool Families in Collibra's MCP Server, Compared**

Collibra's MCP server, available as a plugin in the Claude marketplace, connects AI assistants to an enterprise data intelligence platform. Four families of its tools deal with assets, data classifications, data contracts and assessments. Their names follow different patterns.

| Family | Capability in the marketplace listing | Tools |
|---|---|---|
| Assets | Create, edit and enrich assets of any type | `prepare_create_asset`, `create_asset`, `edit_asset`, `get_asset_details`, `list_asset_types` |
| Data classifications | Manage data classifications | `add_data_classification_match`, `remove_data_classification_match` |
| Data contracts | Work with data contracts | `init_data_contract`, `list_data_contract`, `pull_data_contract_manifest`, `push_data_contract_manifest` |
| Assessments | Named in the tool list only | `create_assessment`, `edit_assessment`, `get_assessment` |

Assets form the largest of the four families, with five tools. It is the only one with a tool whose name begins with `prepare`, which sits beside `create_asset`.

Assessments resemble assets in their verbs. Both families have a create tool, an edit tool and a get tool, and for assessments those three are the whole set.

Data classifications use a matched pair of opposites, one tool to add a classification match and one to remove it.

Data contracts use another vocabulary. The names begin with `init`, `list`, `pull` and `push`, and the last two refer to a data contract manifest.